The first automated test of Leila's contract-summary prompt comes back with a dismal average and not a single passing case. She is new to building with Claude on Google Cloud's Vertex AI and considers telling her manager that the project won't work.

That first number is a baseline score, the result of running an initial prompt through an evaluation framework before any improvements. Claude Academy's course Claude with Google Cloud's Vertex AI says not to be discouraged when it is low, because a low score leaves plenty of room to demonstrate improvement. In the course's athlete meal-planning example, the initial prompt averaged 2.3 out of 10 across 50 test cases with a 0.0 percent pass rate, and the course calls that score perfect for a starting point. Leila records her baseline and begins applying prompt engineering techniques.